A team lead at an online language school is reviewing a contractor's code before it goes live. The code receives notifications from Zoom, and he wants a short checklist to hold it against.

The webhook verification reference in the partner-built Zoom plugin, in the anthropics/knowledge-work-plugins repository, lists four security best practices for Zoom webhooks:

1. Always verify signatures.
2. Check the timestamp to prevent replay attacks, in which a captured request is sent again.
3. Use HTTPS endpoints only.
4. Keep the webhook secret secure.

He can map these onto the code. The signature arrives in the `x-zm-signature` header and the timestamp in `x-zm-request-timestamp`, so the handler should use both. The endpoint address should use HTTPS. The webhook secret token is the key for the signature hash and for URL validation, so he should also look at how the contractor stores it.